**Organization-related error codes in token counting**

`organization_on_hold`, `organization_url_fetch_disabled` and `claude_code_key_creator_not_member` are codes the Claude API's beta `POST /v1/messages/count_tokens` endpoint can return with HTTP status 400. Two more organization-related codes carry other statuses: `organization_media_urls_disabled` is sent with HTTP 403, and `enforced_spend_limit_reached` is sent with HTTP 429. In every case the code is the value of `error.details.error_code` in the response body.